**Incident review: a Managed Agents session ran with no spend cap**

*What happened.* A nightly job created a Claude Managed Agents (beta) session with a `budget` whose amount was `"25.00"`. The platform rejected the value. The job's fallback path then created the session again without a budget. Hours later an engineer noticed the spend and tried to attach a cap to the running session, and that update failed with a 400 error.

*First cause: the amount format.* `max_list_cost.amount` takes whole US cents as a string, above zero and without leading zeros. Decimal forms are refused. Keeping the amount as a string means no float rounding is applied to it. The intended $25 cap should have been:

```python
budget = {
    "type": "limit",
    "max_list_cost": {"amount": "2500", "currency": "USD"},
}
```

The other values were correct, since `"limit"` is the only `type` and `USD` is the only supported `currency`.

*Second cause: timing.* Creation is the one moment at which a budget can be attached. A session that starts without one cannot gain one afterwards. A session that starts with one stays flexible, because its cap can be changed or removed at any time.

*Why the fallback existed.* Its author believed that a cap would kill the session and lose its work. In fact a session at its budget pauses and goes idle with `stop_reason` `budget_reached`. Its history and sandbox are kept as for any idle session, and changing or removing the budget resumes the work that the budget paused.

*Actions.* The fallback was deleted, and the job now stops when session creation fails.